**The `UserPromptSubmit` and `Stop` hook events**

`UserPromptSubmit` and `Stop` are hook events in the Claude Agent SDK, meaning lifecycle points at which the SDK calls a developer's hook function. `UserPromptSubmit` fires when a user message is about to go to the model, and its common uses are injecting context and audit logging. `Stop` fires when the agent turn completes, and it is commonly used for cleanup and metrics.